**Worked example: mapping a subscription business onto Mollie's tools**

Consider a small business that sells a recurring service and wants an AI agent to help with billing. It looks at the Mollie MCP server, which Mollie's Claude marketplace listing presents as a way of making the Mollie API usable by AI agents for payments, subscriptions and account data. The exercise is to match each need of the business to a tool name that the server offers.

*Setting up a subscriber.* The business needs a customer record, a mandate and a subscription. The matching names are `CreateCustomer`, `CreateMandate` and `CreateSubscription`. An existing mandate corresponds to `GetMandate`, and a subscriber who leaves corresponds to `CancelSubscription`.

*Taking a separate payment.* For a charge outside the subscription, the server has `CreatePayment` and the customer-specific `CreatePaymentForCustomer`. Looking things up afterwards falls to `GetPayment` and `GetPaymentMethod`, while `AggregatePayments` is the name that refers to payments in aggregate. Captures have their own pair, `CreateCapture` and `GetCapture`.

*Everything around the billing.* If the business wants a webhook, the relevant name is `CreateWebhook`. For details of the organization there is `GetOrganizationDetails`, and the tool list also contains `GetClientDocs`.

This mapping rests on names alone. The listing does not state the arguments that these tools accept or an order in which they must be called, so the sequence above reflects how the business sorted its needs and is not a procedure prescribed by Mollie.